**Anthropic Java SDK version 3: how to upgrade**

The Anthropic Java SDK is Anthropic's SDK (software development kit) for the Java language, and it is maintained in the anthropics/anthropic-sdk-java repository. This SDK has a version 3. To upgrade a project to version 3, follow the migration guide in the Claude API docs. The repository points developers to that guide for the upgrade, so the Claude API docs are the place to read the steps.